**Q: What are the four Ds? I remember Delegation and I think one was "Debugging".**

Delegation is right, but Debugging is not one of them. The 4D framework of AI Fluency consists of Delegation, Description, Discernment, and Diligence.

The framework is taught in the course "AI Fluency: Framework and foundations" at Claude Academy (academy.claude.com), the free learning site from Anthropic's education team. That course uses the four Ds to teach people how to collaborate with AI effectively, efficiently, ethically, and safely. Debugging comes up elsewhere at Claude Academy, as one of the things you do with Claude Code, Anthropic's product for building software with Claude.